`claude-fable-5-2` and `claude-mythos-5-2` are the only advisor models accepted by a Claude Managed Agents (beta) agent that itself runs on Claude Fable 5.2 or Claude Mythos 5.2. The advisor is the model the primary thread consults mid-turn. Whoever moves an agent to either of these models must set the advisor's `model` field to one of the two IDs, for example:

```json
{"type": "enabled", "model": "claude-fable-5-2"}
```